A contractor named Wen is scripting nightly code reviews in Python with Claude Sonnet 4.6. To preserve lessons, she appends each night's request to one ever-growing message history, and it keeps getting longer.

With Claude's memory tool (`memory_20250818`), which keeps notes in files under `/memories`, she can start clean each time. The Claude Cookbook memory tutorial (May 22, 2025) opened its second session by building a new `messages` list with only the new request and passing the memory handler, `memory`, to the tutorial's `run_conversation_loop` function again:

```python
messages = [
    {"role": "user", "content": f"Review this API client code:\n\n```python\n{code_to_review}\n```"}
]

response = run_conversation_loop(
    client=client,
    model=MODEL,
    messages=messages,
    memory_handler=memory,
    system="You are a code reviewer.",
    max_tokens=2048,
    max_turns=5,
    verbose=True,
)
```

No earlier messages are carried over. The continuity comes from the memory files, which Claude reaches through `memory_handler=memory`.